**How to run and test a Zoom webhook server locally**

These steps follow the Express.js webhook server example in the rest-api skill of the partner-built Zoom plugin (anthropics/knowledge-work-plugins).

**1. Configure the environment.** Create a `.env` file:

```bash
ZOOM_WEBHOOK_SECRET=your_webhook_secret_token_here
PORT=3000
NODE_ENV=production
```

Load it, and stop at startup when the secret is missing:

```javascript
require('dotenv').config();

const WEBHOOK_SECRET_TOKEN = process.env.ZOOM_WEBHOOK_SECRET;

if (!WEBHOOK_SECRET_TOKEN) {
  throw new Error('ZOOM_WEBHOOK_SECRET environment variable is required');
}
```

**2. Expose the server.** The ngrok tool gives a local port a public URL. Install it with `npm install -g ngrok`, start the server with `node server.js`, and run `ngrok http 3000` in another terminal. Enter the resulting HTTPS URL, with `/webhook` appended, in the Zoom webhook configuration, for example `https://abc123.ngrok.io/webhook`.

**3. Test CRC.** The Challenge-Response Check is the validation request Zoom sends when a webhook URL is added or changed. Simulate it with curl:

```bash
WEBHOOK_BASE_URL="http://YOUR_DEV_HOST:3000"

curl -X POST "$WEBHOOK_BASE_URL/webhook" \
  -H "Content-Type: application/json" \
  -d '{
    "event": "endpoint.url_validation",
    "payload": {
      "plainToken": "test_token_123"
    },
    "event_ts": 1654503849680
  }'
```

The server should answer with JSON holding the same `plainToken`, `test_token_123`, and an `encryptedToken`.

**4. Test a signed event.** Ordinary events must pass signature verification, so the test computes a signature first. Set `TIMESTAMP=$(date +%s)` and build a `MESSAGE` of the form `v0:${TIMESTAMP}:{JSON body}`. Then sign it:

```bash
SIGNATURE="v0=$(echo -n "$MESSAGE" | openssl dgst -sha256 -hmac "YOUR_SECRET" -binary | xxd -p)"
```

POST the event to `/webhook` with curl, sending `$SIGNATURE` in the `x-zm-signature` header and `$TIMESTAMP` in the `x-zm-request-timestamp` header.